An amateur astronomy club drives its telescope mount with a command-line program that speaks the Model Context Protocol (MCP) over stdio. One member wants a single Python script that launches the program, lets Claude use its tools, and prints the answer.

Because the server is local, the script runs its own MCP client and uses the client-side MCP helpers in the Anthropic Python SDK (`pip install "anthropic[mcp]"`, Python 3.10 or later). It opens the stdio connection, initializes the session, lists the tools, converts each with `async_mcp_tool`, and waits on the beta tool runner, which executes tool calls automatically.

```python
import asyncio
from anthropic.lib.tools.mcp import async_mcp_tool
from mcp import ClientSession
from mcp.client.stdio import StdioServerParameters, stdio_client

client = AsyncAnthropic()


async def main() -> None:
    server_params = StdioServerParameters(command="mcp-server")
    async with stdio_client(server_params) as (read, write):
        async with ClientSession(read, write) as mcp_client:
            await mcp_client.initialize()
            tools_result = await mcp_client.list_tools()
            runner = client.beta.messages.tool_runner(
                model="claude-opus-5-6",
                max_tokens=1024,
                messages=[{"role": "user", "content": "Where is the mount pointing?"}],
                tools=[async_mcp_tool(tool, mcp_client) for tool in tools_result.tools],
            )
            final_message = await runner.until_done()
            print(final_message)


asyncio.run(main())
```

`await runner.until_done()` supplies the final message.